**I'm writing a mock server for tests against the Anthropic Rust SDK and registered PATCH routes for the organization updates. Is PATCH the right verb, or should it be PUT?**

Neither. In the Anthropic Rust SDK (anthropic-sdk-rust), the `update` methods for these four beta organization resources send an HTTP `POST` to the resource's own path. All four groups sit under `client.beta().organization()`:

| Group and method | Endpoint |
| --- | --- |
| `api_keys().update(ApiKeyUpdateParams)` | `POST /v1/organizations/api_keys/{api_key_id}` |
| `external_keys().update(ExternalKeyUpdateParams)` | `POST /v1/organizations/external_keys/{external_key_id}` |
| `federation().issuers().update(IssuerUpdateParams)` | `POST /v1/organizations/federation_issuers/{federation_issuer_id}` |
| `federation().rules().update(RuleUpdateParams)` | `POST /v1/organizations/federation_rules/{federation_rule_id}` |

Change your mock routes to POST. For each of these resources, `retrieve` uses the same path with `GET`, so the mock has to tell a read from an update by the HTTP method.